**Q: For `claude -p ... --cloud`, what exactly do I pass as the session? All I have is the browser link, and a colleague's ID starts with `cse_` while mine starts with `session_`.**

All of those are accepted. Claude Code's follow-up command, which posts one message to a running cloud session, looks like this:

```bash
claude -p "your message" --cloud <session-id>
```

In place of `<session-id>` you can give the bare `session_...` ID, the bare `cse_...` ID, or the session's claude.ai/code URL. Your browser link works as long as it is that URL, so there's no need to extract the ID from it. This holds for sessions on self-hosted environments (public beta on Team and Enterprise plans) and for Anthropic-hosted sessions.